**Getting targeted growth figures for one company from Claude**

To obtain year-over-year growth rates for Microsoft from Claude, a user spells out five details: Daloopa as the data integration, MSFT as the ticker, revenue, operating margin and free cash flow as the metrics, Q1 2023 through Q4 2024 as the period, and the growth calculation itself. With these, Claude knows what to fetch and how to process it. The opposite is a bare request like "Analyze Microsoft," which leaves open whether the goal is valuation, operations or competitive positioning and could pull hundreds of data points over several years.